An agent is building a care calendar for a houseplant app, and its developer notices that it has overlooked succulents. He wants to hand it a short list of species, one per line, from the terminal where he is watching the run.

The terminal view of `ant beta:sessions connect` (`ant` CLI 1.32.0 or later) has an input line for this. Pressing Enter sends whatever he has typed to the Claude Managed Agents session as a `user.message` event. Because Enter submits, he separates the species with Alt+Enter or Ctrl+J, each of which starts a new line, and presses Enter once the list is complete.

One exception applies. When the session is `terminated` or has been deleted, the view is read-only, so no message can be sent from it.